**I administer our collaboration tools. Am I correct that Zoom Agentic Search honors the access rights people already have?**

That matches how the product is described. The Claude Marketplace listing for Zoom Agentic Search calls it "Permission-aware by design" and explains the phrase in one sentence: "Retrieval respects your existing permissions and comes with admin controls." Retrieval here is the step in which the product finds material to serve as context for an answer given within Claude. The listing therefore makes two claims that matter to an administrator: the user's existing permissions are respected during retrieval, and admin controls are included.